A developer updates an agent, waits for the next cron run, and sees the old version still in use. Scheduled deployments in Claude Managed Agents (beta) work this way by design: each is tied to a single agent version, and later changes to the agent do not move it. Catching up to the latest version takes an update to the deployment that sends the unchanged agent ID once more in `agent` (`Agent` for C# and Go).